The sample report `hiring_decision.md` in anthropics/claude-cookbooks recommends "CONDITIONAL APPROVAL WITH STAGGERED APPROACH" for hiring three senior engineers at TechStart Inc, a fictional company. It calls for milestone-based gates to manage risk. Option A, hiring one engineer per month over three months, receives a score of 9/10 and the label "Best risk-adjusted approach". In the report's sample figures, this option spreads one-time costs to $43K a month, raises initial burn by $22K a month instead of $65K, and gives higher integration quality with a lower risk profile.